**My app has Claude write long files through a tool, and the screen sits empty for ages before any content shows up. Is there a Claude API feature for this?**

Yes, it is called fine-grained tool streaming. The Claude API sends a tool's input to your client while Claude is still generating it, skipping the server-side buffering and JSON validation that normally come first. Removing that step shortens the wait for the first fragment of a large parameter, and a document or a block of code is exactly that kind of parameter. This makes the feature a good fit for latency-sensitive applications like yours. Turn it on by setting `eager_input_streaming` to `true` on the user-defined tool in a streaming request. Since the input is unvalidated, it can be partial or invalid JSON, so guard your parse.